Global brands that need to translate content and manage localized material at scale can do that work on a translation management platform. One such platform, which runs in the cloud, is Smartling. The statement that global brands rely on it for this purpose comes from Smartling's listing in the Claude plugin marketplace, where its plugin can be added to Claude.